Every time an event-ticketing company updates the list of workspaces allowed to use its AWS KMS key, someone copies identifiers from the Claude Console into a spreadsheet by hand. The infrastructure lead would rather have code fetch them.

The Get Workspace endpoint covers this. It returns a workspace's compartment ID in the `compartment_id` field, the same value that the Console's Data retention page shows as **Compartment ID** under **Encryption key**. A compartment ID is what an AWS KMS key policy lists to let a workspace use a customer-managed encryption key (CMEK). The fetched value belongs in this part of the `AllowAnthropicCMEKCrypto` statement's condition:

```json
"StringEqualsIfExists": {
  "kms:EncryptionContext:anthropic:compartment_uuid": ["<COMPARTMENT_UUID>"]
}
```

The field is named `compartment_id` in the endpoint's response, while the policy key ends in `compartment_uuid`. The policy must contain the ID before the key is attached to the workspace.